Nothing should get lost when the skill meant to receive an email is missing from an owner's setup of Anthropic's Small Business plugin. Claude is instructed to say by name which skill is not installed and to hold on to the item; dropping it or pretending it was handled is ruled out. In the example given, two vendor bills stay in "needs you" with their due dates pulled out because `ap-processor` is absent. Installing it or doing the work by hand is left to the owner. This rule comes from the inbox-manager skill.